Before committing to any application code, a freelance data journalist named Farid wants to check from his terminal that his Anthropic key works and that a spreadsheet export goes through.

One curl command does it. The Claude API's beta Upload File method listens at `https://api.anthropic.com/v1/files` and takes the file as form-data:

```bash
curl https://api.anthropic.com/v1/files \
    -H 'Content-Type: multipart/form-data' \
    -H 'anthropic-version: 2026-10-21' \
    -H "Authorization: Bearer $ANTHROPIC_API_KEY" \
    -F 'file=@/path/to/file'
```

The first header declares the multipart body, and the second sets `anthropic-version` to `2026-10-21`. The third passes his key as a bearer token, read from the `ANTHROPIC_API_KEY` environment variable. The `-F` option attaches his export as the form part named `file`, once he swaps in its real path. A 200 reply contains the file's metadata, including an `id` such as `file_011CNha8iCJcU1wXNR6q4V8w`.